# Design Note: Entry Conditions for Prompt Work on a Claude Feature

**Context.** A team plans a feature in which Claude drafts product descriptions for an online catalog. Two engineers want to begin tuning prompts this week. No prompt exists yet, and nobody has agreed on what a good description is.

**Decision.** Tuning begins only after three entry conditions are met. They match what Anthropic's prompt engineering guidance for Claude takes as given.

| Condition | Current state |
|---|---|
| Success criteria for the use case are clearly defined | Missing |
| The team has ways to test empirically against those criteria | Missing |
| A first draft prompt exists to be improved | Missing |

**Closing the first two gaps.** A team without these foundations should spend time on them before any prompt engineering. One engineer will write the criteria and tests, drawing on the tips in Anthropic's guide "Define success criteria and build evaluations".

**Closing the third gap.** The other engineer will generate the draft with the metaprompt recipe from the Claude Cookbook. This recipe is a prompt generator notebook, stored as `misc/metaprompt.ipynb` in the `anthropics/claude-cookbooks` GitHub repository, and it opens in Google Colab:

```
https://colab.research.google.com/github/anthropics/claude-cookbooks/blob/main/misc/metaprompt.ipynb
```

The generated prompt counts as a first draft, which is the thing that prompt engineering then improves.

**After entry.** Once all three rows are filled, revisions draw on "Prompting best practices". Anthropic maintains that page as the living reference for Claude prompting techniques and names it as the starting point, including for model-specific tuning guidance on Claude's latest models.